The owner of a web design studio keeps postponing follow-ups and has begun to wonder how long an inquiry stays warm. Some arrived under two weeks ago, while others are closer to three weeks old.

Lead age, the number of days a lead has existed, serves as a timing signal in the happy-path example of the lead-triage skill, part of Anthropic's Small Business plugin. The note on sample lead Sarah Chen says "Lead is 12 days old (prime window)," and the advice is to offer her a 20-minute demo. Sample lead Priya Nair is 18 days old and labeled "approaching stale," so the advice is one more value-add touch before deprioritizing her. Age is reported separately from last activity, which was 2 days ago for Sarah and 9 days ago for Priya.